Refusals, the responses in which Claude declines a request, can appear in four Claude Platform contexts that each have their own description: batches, threads, compaction and Managed Agents. How a refusal shows is documented for every one of them. The Refusal responses reference holds these descriptions, next to the fields of a refusal and the account of when it arrives.